# Retention and location of workspace content on Claude Platform on AWS

Three separate questions describe what happens to a prompt sent through Claude Platform on AWS, the Anthropic-operated Claude API platform billed through AWS Marketplace: who processes it, where it is handled, and how long it is kept.

## Who

Inference inputs and outputs have Anthropic as their data processor, and customers come under Anthropic's data use terms. AWS's share under the marketplace model is billing and identity metadata.

## Where

Anthropic uses AWS infrastructure to process API requests, run model inference and store workspace content, such as prompts, outputs, files, Skills and batches. Older workspaces are an exception. If a workspace was created before September 18, 2026, 00:00 UTC, Anthropic might process its requests, store its data and run its inference outside AWS. Subservices might change without notice for workspaces on either side of that date. The `inference_geo` parameter, set for each request, pins inference to a specific geography.

## How long

The retention policy matches that of the first-party Claude API. Zero Data Retention (ZDR) is available on request, and the organization's Anthropic account representative is the contact for enabling it.

ZDR might not extend to every model. Covered Models, a group that includes Claude Opus 5.6, require 30-day data retention unless the organization qualifies to use them under ZDR. Having ZDR enabled and qualifying for Covered Models under ZDR are thus two different things, and the account representative can say whether an organization qualifies. Without that qualification there are two paths: keep any workload that needs ZDR on a model that lacks the 30-day requirement, or take one of the other ways to use a Covered Model.